A Claude Code plugin marketplace is a curated collection where developers can discover and install plugins, the bundles of slash commands, agents, MCP (Model Context Protocol) servers, and hooks that customize Claude Code. Anyone can build and host plugins and create a marketplace. Anthropic describes three uses for marketplaces: sharing plugins with the community, distributing approved plugins across an organization, and building on existing solutions for common development challenges.